The owner of a landscaping business calls every extra payment to his crews "discretionary." His in-house lawyer doubts that all of them can be left out of overtime calculations.

The wage-hour-qa skill, in the employment-legal plugin of Anthropic's claude-for-legal repository, describes true discretionary bonuses under 29 U.S.C. §207(e)(3) as a narrow category. Both the fact of payment and the amount must be within the employer's sole discretion, determined at or near the end of the period.

That matters because discretionary bonuses are among the eight exclusions from the FLSA regular rate, the hourly figure used for overtime, while non-discretionary ones are included. For each payment, the lawyer asks whether the owner alone decided whether to pay, whether he alone decided how much, and when he decided. The skill treats most bonuses a reasonable employee would expect as a matter of course as non-discretionary.